**Q: Last time I tried, `CLAUDE_ENV_FILE` did nothing on Windows, so I assumed it isn't supported there. Still true?**

Your experience fits older versions, where it was a no-op on Windows. Claude Code 2.1.111 (April 16, 2026) fixed that: `CLAUDE_ENV_FILE` and the environment files from SessionStart hooks began to apply on Windows.

The release also corrected Windows permission rules. Rules with drive-letter paths became correctly root-anchored, and paths that differ only in the case of the drive letter were recognized as the same path. For example, `C:\work` and `c:\work` count as one location. Run `claude --version` to confirm you have 2.1.111 or later before testing again.